`Skills` is the field of `anthropic.ContainerParams` that lists the Agent Skills for a Messages API request in the Anthropic Go SDK. It does not work alone: skills need a code execution tool declared in the same request. The list goes in `Container`, and the tool goes in `Tools`. The code execution tool is server-executed, and the call is non-beta.

```go
Container: anthropic.MessageCreateParamsContainerUnion{
    OfContainers: &anthropic.ContainerParams{Skills: skills},
},
Tools: []anthropic.ToolUnionParam{
    {OfCodeExecutionTool20260521: &anthropic.CodeExecutionTool20260521Param{}},
},
```

Here `skills` is a `[]anthropic.SkillParams`, and both fields belong to the `anthropic.MessageNewParams` passed to `client.Messages.New`.